Short on time before a morning meeting, a portfolio manager asks whether the automated preview can skip what executives said on the last call and go straight to drafting. The `earnings-preview-single` skill in the S&P Global plugin (anthropics/financial-services repository) does not allow that. Its Phase 2, Earnings Transcript Analysis, is marked mandatory and must be completed before any writing.

Retrieval takes two calls. Claude first calls `get_latest_earnings_from_identifiers` to get the `key_dev_id`, the identifier of the most recent completed earnings call. It then passes that value to `get_transcript_from_key_dev_id`, which returns the transcript. The step fits the skill's broader rule that all research and data collection in Phases 1-5 be finished before any part of the report is written. Management quotes in the report must also be copied word for word from the transcript.